**Q: Hi! First week using the Claude Admin API. A designer is already in our Claude Console organization and now has to work in our prototyping workspace. Which Python call lets him in?**

Use `client.organization.workspaces.members.add`, which gives a user access to one specific workspace. The workspace's `wrkspc_...` ID is the first argument, followed by `user_id` and `workspace_role` as keywords:

```python
import anthropic

client = anthropic.Anthropic()

member = client.organization.workspaces.members.add(
    "wrkspc_01JwQvzr7rXLA5AGx3HKfFUJ",
    user_id="user_01WxYzAbCdEfGhJkMnPqRsTu",
    workspace_role="workspace_developer",
)
print(member.user_id, member.workspace_role)
```

The returned member has `user_id` and `workspace_role`. Adding a member in a Claude Console organization sends an access token, so export it as `ANTHROPIC_AUTH_TOKEN` and unset `ANTHROPIC_API_KEY` first. If both variables are set, the SDK sends the API key. You can find his `user_...` ID with `client.organization.users.list`.